Asking people in every office and on every VPN whether Claude still opens is how a Claude Enterprise organization confirms that its list of allowed networks is complete. Allow for delay when reading their answers. Most changes apply within 15 minutes, while already-open connections, Remote Tools and the Office add-ins can lag beyond that. This check follows saving the IP allowlist, a beta feature that limits access to specific IP ranges.